A freelancer builds a menu-translation service for one client and a real-estate listing writer for another. Both run on the Claude API in separate workspaces, and she has a saved login for each. She'll spend all week on the listing writer, is tired of naming the login on every command, and can't recall exactly what she called it.

Those saved logins are profiles in Anthropic's `ant` CLI, and two subcommands cover her needs. `ant profile list` lists the profiles for inspection. `ant profile activate <name>` switches the default profile:

```sh
ant profile list
ant profile activate listings
```

Later commands use `listings` without any flag, provided no higher-priority credential is set. An exported `ANTHROPIC_API_KEY` or `ANTHROPIC_AUTH_TOKEN` would override the default profile, so `ant auth status` is the check for which credential source and profile actually won.